# Before and after: two edits when a job's needs change

A team runs a coding agent on Claude Managed Agents (beta `managed-agents-2026-04-01`) through raw HTTP. Two new requirements arrive, and each one changes a different request body.

## Edit 1: permit the host `api.example.com`

Network access is part of the environment. The body sent to `POST /v1/environments` pairs a `name` with a `config` object, where `type` is `"cloud"` for a cloud environment and `networking` describes access.

Before:

```json
{
  "name": "my-dev-env",
  "config": {
    "type": "cloud",
    "networking": { "type": "limited", "allow_package_managers": true, "allow_mcp_servers": true }
  }
}
```

After, the `networking` object gains an `allowed_hosts` list that names the specific host:

```json
"networking": {
  "type": "limited",
  "allow_package_managers": true,
  "allow_mcp_servers": true,
  "allowed_hosts": ["api.example.com"]
}
```

## Edit 2: let the agent search the web

Tools are configured in the body of `POST /v1/agents`. The `agent_toolset_20260401` entry has a `default_config` object, which here holds `"permission_policy": {"type": "auto"}`, and a `configs` array whose items address individual tools by `name`.

While the job was general-purpose coding help, both web tools were correctly off:

```json
"configs": [
  { "name": "web_fetch", "enabled": false },
  { "name": "web_search", "enabled": false }
]
```

The new job description explicitly calls for searching the web, which is the condition for enabling a web tool:

```json
"configs": [
  { "name": "web_fetch", "enabled": false },
  { "name": "web_search", "enabled": true }
]
```

Had the job merely become more open-ended, both entries would have stayed `false`.